**Q: I keep editing skills and plugins while my TypeScript Agent SDK app is running. Is there a reload call? Also, is there any way to read a file through the query object?**

Both exist on the `Query` object returned by `query()`. It has three reload methods and two file methods:

```typescript
reloadPlugins(options?: {
  holdOnCacheImpact?: boolean;
  addPlugins?: SdkPluginConfig[];
}): Promise<SDKControlReloadPluginsResponse>;
reloadSkills(): Promise<SDKControlReloadSkillsResponse>;
reloadOutputStyles(): Promise<SDKControlReloadOutputStylesResponse>;

readFile(
  path: string,
  options?: { maxBytes?: number; encoding?: 'utf-8' | 'base64' }
): Promise<SDKControlReadFileResponse | null>;
seedReadState(path: string, mtime: number): Promise<void>;
```

`reloadSkills()` and `reloadOutputStyles()` take no arguments, while `reloadPlugins()` accepts the optional `holdOnCacheImpact` and `addPlugins` fields. `readFile()` can resolve to `null`, so check the result before using it. Its `encoding` option is `'utf-8'` or `'base64'`, and `maxBytes` is a number. `seedReadState()` takes a path and a numeric `mtime`.